### A policy helper that runs cleanly but changes nothing

If a Claude Code `policyHelper` executable exits `0`, raises no error, and its rules still don't take effect, check the top level of its JSON. Printing settings such as `permissions` directly at the top applies nothing, silently, and Claude Code carries on with the other managed sources in the normal way. The settings need one wrapping level:

```json
{"managedSettings": {"permissions": {"deny": ["Read(//etc/secrets/**)"]}}}
```

Claude Code takes the helper's policy only from the envelope's `managedSettings` key.